**Reference card: what five `/claude-api` subcommands do to a project**

Before running a subcommand in a shared repository, it helps to know what kind of action follows. The subcommands below belong to `claude-api`, the open-source Agent Skill that supplies Claude with reference material for the Messages API and Claude Managed Agents (beta).

| Subcommand | Kind of action | Conditions |
| --- | --- | --- |
| `/claude-api managed-agents-secure` | Read-only check of an agent's settings | Skill bundled with Claude Code |
| `/claude-api managed-agents-onboard` | Interview-driven walkthrough for a new Managed Agent | Managed Agents is in beta |
| `/claude-api migrate` | Step-by-step guidance to a newer Claude model | |
| `/claude-api user-profiles` | Changes existing code | Skill bundled with the latest Claude Code |
| `/claude-api customer-zdr-eligibility` | Writes code | Latest Claude Code, with further limits below |

**Inspecting.** The security check compares an agent's settings with the guide "Secure your Managed Agents deployment" and modifies nothing.

**Guiding.** Onboarding sets up a new agent by asking questions. Migration covers the breaking changes and behavior shifts that come with a newer model. Separately from that subcommand, the skill holds current model IDs, context window sizes, and pricing.

**Producing code.** Both remaining subcommands concern end customers, the people who reach Claude through your product. After `user-profiles`, the code creates user profiles and attributes requests. `customer-zdr-eligibility` produces a check of which end customers are eligible for zero data retention (ZDR). It is unavailable when telemetry is off, and also when Claude Code runs through a cloud platform or a Claude apps gateway.